**Q: We run Claude with zero data retention. A colleague says the newest models keep our prompts anyway. Is that true, and since when?**

It is true for a specific group of models. Under Anthropic's data retention policy for covered models, which takes effect on June 9, 2026, prompts sent to a covered model and the outputs it generates are kept for 30 days to support Anthropic's safety work. The rule holds on every platform where these models are offered.

"Covered models" means Mythos-class models, plus any future models with similar capabilities that Anthropic designates as covered. If you use any other Claude model, nothing changes for it, and that usage stays under your current terms.